Claude Mythos 5.2 has the Claude API model ID `claude-mythos-5-2`. Requests for "mythos" with no version, and for "mythos 5.2", both refer to this model. Access is limited to verified organizations. Any organization that is not verified should use Claude Fable 5.2, whose ID is `claude-fable-5-2`, in place of Mythos 5.2.